**Two file-safety jobs that can't wait for the new release**

An animation studio's agents keep storyboard drafts in their session workspaces on Kubernetes. The team runs self-hosted Claude Managed Agents 0.16.0, deploys through Argo CD, and planned to put every settings change into the 0.20.0 rollout.

Two tasks have to happen on the old release instead.

First, 0.17.0 and earlier can delete files that a session still needs when `dispatcher.retentionDays` is more than `0`. The team sets it to `0` and applies that change to the old release before upgrading, through Argo CD because that's the tool it uses.

Second, an upgrade from 0.16.0 or earlier can permanently delete the `/workspace` volumes of sessions that were deleted or lost in a restore. Any storyboards still wanted from those volumes must be copied out while the old release is running.